**Q: My MCP server only runs on my laptop, so I figured listening on 0.0.0.0 with no auth is harmless. Am I missing something?**

Yes. A local server can still be reached from the web: without the right protections, attackers could use DNS rebinding to interact with local Model Context Protocol (MCP) servers from remote websites.

For the Streamable HTTP transport in revision 2026-07-28, a server running locally SHOULD bind only to localhost (127.0.0.1) instead of all network interfaces (0.0.0.0). Servers also SHOULD implement proper authentication for all connections. Those two recommendations sit alongside a strict requirement: servers MUST validate the `Origin` header on all incoming connections. Change your bind address to 127.0.0.1, add authentication, and check `Origin`.